The static-analysis step in a locksmith directory's build pipeline reports new messages after a small update of the Anthropic PHP SDK, while the Claude-written listing blurbs are produced as before. The developer drafts a complaint that the release broke its versioning promise.

The SDK's policy allows for this case. The package follows SemVer (semantic versioning) conventions, and it also treats improvements to its PHPDoc type definitions as non-breaking changes. PHPDoc types are annotations in code comments, and they are non-runtime, so a release may improve them without counting as a breaking change.

If the new messages trace back to improved PHPDoc types, the update was within policy. The developer can review the flagged lines against the new definitions and should expect similar improvements in later releases without a major version bump.